**Q: Once our employee interviews in Ontora have come in, I'd like to dig through the findings from Claude and maybe pull out a report or a transcript. What tools does the connector have for that side of things?**

For results, the Ontora connector lists `query_campaign`, `aggregate_facts` and `get_question_results`; a campaign in Ontora is a group of interviews around a shared topic. For reports it has `get_report_outline`, `get_report_section` and `export_report_markdown`. Transcripts are covered by `get_transcript_page` and `export_transcript_markdown`. These match what Ontora's listing in the Claude marketplace promises users: answers grounded in the team's knowledge and source evidence, along with supporting quotes, transcripts and reports to review.